**`PhoneFailedReason_*` codes 0 to 5 in the Zoom Windows Meeting SDK**

The `PhoneFailedReason_*` values are the Zoom Windows Meeting SDK's phone error codes. In the partner-built Zoom plugin's troubleshooting guide, written for SDK v6.7.2.26830, the first six are:

| Code | Name | Meaning |
|---|---|---|
| 0 | `PhoneFailedReason_None` | Initial status |
| 1 | `PhoneFailedReason_Busy` | Telephone service is busy |
| 2 | `PhoneFailedReason_Not_Available` | Service not available |
| 3 | `PhoneFailedReason_User_Hangup` | User hung up |
| 4 | `PhoneFailedReason_Other_Fail` | Other failure |
| 5 | `PhoneFailedReason_No_Answer` | No answer |